# Worked example: a shared `AGENTS.md` and a branch switch

A coding assistant runs on the Claude API with Claude Opus 5.6, a model with preserved thinking, where changing earlier content can invalidate Claude's thinking. The assistant builds `system` and the first message once and resends both unchanged.

**The shared file.** The repository holds an `AGENTS.md` that outside contributors can edit, and the user wouldn't expect Claude to trust it. Because of indirect prompt injection, its text travels only inside a `tool_result` block, starting with the first version. It never appears in a system message or in user message text, and this new conversation keeps it out of `system`.

On load and on each change, the application has two options:

- It tells Claude to read the file with a tool and leaves the file's text out of that message.
- It writes the tool call itself. After the next user message, it appends an `assistant` message with a `tool_use` block, followed by a `user` message whose `tool_result` block contains the text.

**Other files.** A style guide that the user expects Claude to follow can go in a user message. A rules file controlled only by the operator can go in a `role: "system"` message on a model that accepts system messages. It is loaded once, and revised versions are appended.

**The branch switch.** The user moves to `release-2`. The new value gets a separate text block in the user message about to be sent, placed after any tool results:

```json
{
  "role": "user",
  "content": [
    { "type": "text", "text": "Environment update: the current branch is now release-2." },
    { "type": "text", "text": "Run the tests again." }
  ]
}
```

That block remains in the history. The branch is mentioned again only when it next changes.